`SDK/lib/` is the libraries folder in the project layout that the Zoom plugin's build errors guide expects for the Zoom Video SDK for Windows. It contains `sdk.lib`, the library that the project must link. The guide, found in the partner-built Zoom plugin in anthropics/knowledge-work-plugins, has the developer add the folder to Visual Studio's Additional Library Directories and the file to Additional Dependencies:

```
$(SolutionDir)SDK\lib
```

```
sdk.lib
```